**Walk me through two days of the Compliance API Security posture check for a control with a `review_due` attestation and an empty SIEM history.**

Use `oauth_conditional_access`, with run 1 as your first run for the organization.

**Run 1.** Nothing is stored, and the response has an `attestation` with `state` `review_due`. That fits row 10, Look into. Since this is the first run, you store a placeholder for the missing activity at once, with no review.

**Run 2.** The response is the same, but the placeholder now takes part: the decision table reads it as an `attested` activity at the same `attested_at`. With `state` `review_due`, the control fits row 5, Expected. The attestation is not in effect, so you act once on `review_due`.